Client Zero is a company's name for its practice of being its own first customer, and under it the company uses Claude company-wide. It said the lessons from that use, joined with its expertise in systems integration and security, go into helping public sector customers and enterprises in Japan put AI into production with Claude. The company is NEC, a launch partner of Anthropic's Claude Partner Network reseller program.